**Q: I'm new to the `/build-dashboard` skill in Anthropic's data plugin. What does the HTML for one of those headline-number cards look like?**

The build-dashboard skill, part of the data plugin in Anthropic's knowledge-work-plugins GitHub repository, calls these KPI cards and provides a template for them. Each card is a `div` with the class `kpi-card` that holds three child divs: a label, a value and a change indicator.

```html
<div class="kpi-card">
    <div class="kpi-label">Total Revenue</div>
    <div class="kpi-value" id="kpi-revenue">$0</div>
    <div class="kpi-change positive" id="kpi-revenue-change">+0%</div>
</div>
```

Note how the ids pair up. The `kpi-value` div has an id such as `kpi-revenue`, and the `kpi-change` div uses that same id with `-change` appended, giving `kpi-revenue-change`. The skill's `renderKPI` function finds the change element by looking up `elementId + '-change'`.